**`custom3p_skill_scan_completed` and `custom3p_plugin_scan_completed`**

`custom3p_skill_scan_completed` records hold scan results, and they appear in the telemetry export of Claude Desktop on third-party (3P) if skill scanning is turned on. In Claude Desktop 20.10192.0 or later, the export also carries `custom3p_plugin_scan_completed` records for uploaded plugins. The summary in a record can quote the skill or plugin, even when content capture (`otlpContentCapture`) is off.